The Ravio MCP is an integration in the Claude marketplace that connects Claude to Ravio's compensation data. Among its tools are three calculation tools, each with a name that starts with `calculate`:

```
calculate_equity_upside
calculate_hourly_pay
calculate_vesting_schedule
```

Their names point to equity upside, hourly pay and vesting schedules. Ravio's listing gives the tool names without describing their inputs or outputs.